**Code review: context tools on an MCP server**

This review compares a draft Model Context Protocol server with the non-normative server guidance in SEP-2567 (created 2026-03-11). That proposal replaces sessions with state handles, which are server-minted strings returned by a creation tool and passed to later tools. The draft sets up its state in two `tools/call` requests:

```jsonc
{ "name": "create_context", "arguments": {} }
{ "name": "set_cluster",
  "arguments": { "ctx": "context_user42_2026-03-11", "cluster": "staging" } }
```

**Comment 1: let creation take parameters.** Between these two calls the context exists half-configured, and setup costs two round-trips. SEP-2567 prefers `create_context(cluster="staging")`, which needs one:

```jsonc
{ "name": "create_context", "arguments": { "cluster": "staging" } }
```

**Comment 2: make the handle opaque.** The value `context_user42_2026-03-11` has the same flaw as the SEP's counterexample `cart_user42_2026-03-11`. Readable structure tempts clients to parse the string and models to guess it. Something in the style of `bsk_a1b2c3` avoids that.

**Comment 3: move the lifetime policy.** The draft states its expiry rule only in server documentation, where the model cannot see it. The rule belongs in the description of the `create_*` tool, so that it is visible when the model decides to create state. The SEP's sample wording is "returns a basket_id; baskets expire after 24h idle". The phrase "the state lasts until the connection closes" also has to go, because handles outlive connections by design.

**Comment 4: say when a handle has expired.** The draft answers "invalid argument" for expired or destroyed state. A message on the model of "basket `bsk_a1b2c3` has expired" lets the model recover by calling the `create_*` tool again. According to the SEP, an opaque error typically leads to retries or failure.